Building a `tool_result` block by hand is the answer when an SDK helper adds `is_error` automatically and the result also needs a `status` for async tools. The Claude Messages API accepts only one of the two fields on a block, and it treats `is_error: false` as present. A hand-built block keeps `status`, uses `"failed"` for a failure, and omits `is_error`. Left to the helper, the block ends up with both fields, and the API answers with the 400 error `` `status` and `is_error` cannot be sent together ``.